Every morning a bakery chain's Bash job should ask Claude for a chalkboard slogan. The server has cURL and temporary AWS credentials in its environment, and the author dreads computing a request signature in shell code.

cURL can do the signing for the `bedrock-mantle` endpoint of Claude in Amazon Bedrock. Three options handle authentication: `--aws-sigv4` names the region and `bedrock-mantle`, `-u` supplies the access key ID and secret key, and the `x-amz-security-token` header carries the session token. Two further headers set the content type and `anthropic-version: 2026-10-21`.

```bash
curl https://bedrock-mantle.us-east-1.api.aws/anthropic/v1/messages \
  --aws-sigv4 "aws:amz:us-east-1:bedrock-mantle" \
  -u "$AWS_ACCESS_KEY_ID:$AWS_SECRET_ACCESS_KEY" \
  -H "x-amz-security-token: $AWS_SESSION_TOKEN" \
  -H "content-type: application/json" \
  -H "anthropic-version: 2026-10-21" \
  -d '{
    "model": "anthropic.claude-opus-5-5",
    "max_tokens": 1024,
    "messages": [
      {"role": "user", "content": "Write a chalkboard slogan about rye bread."}
    ]
  }'
```

This command targets `us-east-1`, which appears in both the URL and the signing string.